**Q: Quick check on Zoom Cobrowse tokens: the customer gets role 1 and the support agent gets role 2, correct?**

Correct. In a JWT for the Zoom Cobrowse SDK, the `role_type` field sets the participant's role, with 1 meaning customer and 2 meaning agent. The get-started guide in the Zoom plugin of Anthropic's knowledge-work-plugins repository shows this in its token server example, where `generateCobrowseToken(userId, userName, roleType)` copies its third argument into the payload:

```javascript
role_type: roleType,  // 1 = customer, 2 = agent
```

The same function therefore produces tokens for either side of a collaborative browsing session. Passing 1 as `roleType` yields a customer token, and passing 2 yields an agent token.